**First run of the Long-Horizon Coding Agent demo**

The "First run" step in the deployment checklist of Anthropic's archived Long-Horizon Coding Agent demo starts with four actions in order. The deployer runs `make reset`, creates an issue on the target repo, adds a 🚀 reaction from an account listed in the `AUTHORIZED_APPROVERS` repository variable, and then starts the workflow:

```bash
gh workflow run "Agent Builder" --repo <GH_OWNER>/<GH_REPO> -f issue_number=<N>
```

`<GH_OWNER>/<GH_REPO>` is the target repository and `<N>` is the issue number. `make reset` closes issues and deletes branches in the repository set by `GITHUB_REPO`, so that value must point at the new repo.